# Code review: telemetry destination setup in Rust

The change under review uses the Anthropic Rust SDK to create an organization telemetry destination and then test it.

```rust
// create_params: TelemetryDestinationCreateParams
let created = client.beta().organization().telemetry_destinations()
    .create(create_params).await;

// test_params: TelemetryDestinationTestParams
let tested = client.beta().organization().telemetry_destinations()
    .test(test_params).await;
```

**Namespace: correct.** Telemetry destinations, like plugins, plugin marketplaces, academy enrollments, connectors, connector requests and connector request blocks, live under the beta path `client.beta().organization()` and map to `/v1/organizations/...`. Passing one params struct per call and awaiting it is the right shape, and `list` calls resolve to `Page<T>`.

**Return types: keep them apart.** `create` sends `POST /v1/organizations/telemetry_destinations` and produces a `BetaTelemetryDestination`. `test` sends `POST /v1/organizations/telemetry_destinations/{destination_id}/test` and produces a different type, `BetaTelemetryDestinationTestResponse`.

**Planned follow-up methods.** `retrieve(TelemetryDestinationRetrieveParams)` is a `GET` and `update(TelemetryDestinationUpdateParams)` is a `POST`, both on `/v1/organizations/telemetry_destinations/{destination_id}` and both producing `BetaTelemetryDestination`. `delete(TelemetryDestinationDeleteParams)` sends `DELETE` to that path and produces `BetaDeletedTelemetryDestination`. `list(TelemetryDestinationListParams)` reads `GET /v1/organizations/telemetry_destinations` and produces `Page<BetaTelemetryDestination>`.

**Shared "check" helper: reconsider.** The author suggested one helper for `test` and for plugin marketplace validation. The marketplace methods on `client.beta().organization().plugin_marketplaces()` have another shape. `validate_archive(PluginMarketplaceValidateArchiveParams)` posts to `/v1/organizations/plugin_marketplaces/validate_archive`, and `validate_repository(PluginMarketplaceValidateRepositoryParams)` posts to `/v1/organizations/plugin_marketplaces/validate_repository`. Neither path has an ID segment, and both produce `BetaPluginMarketplaceValidationReport`.